**Which skills come with Kane CLI Agent Tests?**

The Kane CLI Agent Tests plugin in the Claude marketplace includes five skills, each meant for a particular kind of request:

- `scaffold-agent-tests` handles requests to set up or plan agent, end-to-end or Kane tests.
- `kane-write-e2e` writes tests for approved acceptance criteria.
- `run-kane-tests` runs the repo's tests with the repo's own runner.
- `kane-failure-triage` deals with failing or flaky tests and classifies the failure first.
- `kane-pr-evidence` writes a short Tested section, for example for a pull request description.

Every one of the five skill descriptions begins with "Use only when the user asks," so each skill is tied to an explicit request.